**`limit` on List chats**

`limit` is an optional number that sets the maximum number of results returned by the Claude API compliance endpoint `GET /v1/compliance/apps/chats`. Its default is 100, its minimum is 1 and its maximum is 1000. The value is a ceiling, so a page can contain fewer chats than requested.

```http
GET /v1/compliance/apps/chats?limit=1000
```